A shell script full of cURL commands is being converted to Ruby at a farmers' market vendor directory. The developer has begun copying each header line into a helper so that the new code sends what the old script sent.

Most of that helper is unnecessary. The old script called the Admin API for customer-owned storage in Enterprise Frontier Safeguards (EFS, in beta), and with cURL it had to send `authorization: Bearer` and `anthropic-version: 2026-10-21` itself. The Anthropic Ruby SDK sends the credential and the `anthropic-version` header for you, as do the Go, Java, PHP and Rust SDKs. The developer supplies the `org:admin` access token through `ANTHROPIC_AUTH_TOKEN` and unsets `ANTHROPIC_API_KEY`.

The beta header is the partial exception. The SDK includes `anthropic-beta: efs-2026-10-01` on External Storage requests, but workspace requests that set `inference_data_privacy` need that value passed explicitly.